**Which current Claude model defaults to `high` effort?**

*I never set effort. I thought every Claude model landed on the same default, and that all of them think all the time. True?*

Both assumptions have an exception. On the Claude API, the effort parameter defaults to `high` for Claude Fable 5.2, but to `medium` for Claude Opus 5.6, Claude Sonnet 5.6, and Claude Haiku 5.5. Leaving it unset therefore gives Fable 5.2 a different level than the other three.

All four use adaptive thinking, where the model decides how much to think, steered by effort. It is always on for Claude Fable 5.2, Claude Opus 5.6, and Claude Sonnet 5.6. Claude Haiku 5.5 is listed simply as Adaptive, without the "always on" label.